Reviewing a colleague's pull request, Priya sees two Bedrock resource patterns in a permissions file and is tempted to delete one as a duplicate. The file belongs to Claude apps gateway, the private endpoint that forwards Claude Code requests to Amazon Bedrock using its own IAM role.

Both lines have to stay. The gateway's Bedrock policy must cover the cross-region inference-profile ARNs and also the underlying foundation-model ARNs. Anthropic's US-region AWS example lists them this way:

```json
"Resource": [
  "arn:aws:bedrock:${AWS_REGION}:${ACCOUNT_ID}:inference-profile/us.anthropic.*",
  "arn:aws:bedrock:*::foundation-model/anthropic.*"
]
```

The shell fills in `AWS_REGION` and `ACCOUNT_ID` when the policy file is written. The `us.anthropic.*` prefix matches the gateway's built-in model catalog, which resolves to those profiles. In a non-US region, Priya's team would add a `models:` block to the gateway configuration with that geography's inference-profile IDs and change the ARN prefix to match. The policy comes from a working example, not a supported production deployment.